Attribution, mention and actual support are treated as three distinct things when one skill from the Claude marketplace examines citations. The material that it analyzes, as its listing states, is the visible citations and the source domains that are linked. Within the AI Visibility - Automations.app plugin on claude.com, this analysis is handled by the skill called ai-visibility-citation-map.